Onboarding a first customer is one way to get a user profile approved by Anthropic, and using a single user profile for an entire application is the other. A company needs that first approval in hand before it sends any test requests. This ordering applies to companies setting up Claude Platform to offer Enterprise Frontier Safeguards (EFS) to their customers.